A vault credential for an MCP (Model Context Protocol) server in Claude Managed Agents belongs to exactly one server URL. Anthropic looks at the URLs of the servers that the agent declares in `mcp_servers` and matches each credential to its server by that URL. A vault is a credential store, and a session gets one through the `vault_ids` field of its create request:

```json
{
  "agent": "agent_abc123",
  "environment_id": "env_abc123",
  "vault_ids": ["vlt_abc123"]
}
```